Editors at a sports-news site rate the match recaps that Claude drafts, and a dashboard groups those ratings by model. The dashboard takes the model name from the outgoing request, so every recap counts under `claude-opus-5-5`, even when it declined and a backup wrote the piece.

The site uses client-side fallback, beta middleware in the Claude SDKs that retries a refused request on the next listed model. The response carries the missing information. It names the model that actually answered, read in Python as `response.model`, and it contains `fallback` blocks that mark each handover between models.

Server-side fallback, where the API does the retry, reports in the same two ways. Some details differ between the two, so parsing code written for one should be checked against the client-side fallback reference before reuse.